A community theater's box-office agent can check seat availability, edit the program file, and email every ticket holder. The volunteer developer is relaxed about the first two but wants a person to say yes before any mass email goes out. So far the only guard is a sentence in the system prompt asking the agent to be careful.

Permission policies in Claude Managed Agents are settings built for this decision. They control whether each call to the agent's tools is allowed, waits for your approval, or is checked by the server, and they apply to built-in tools, MCP tools and custom tools alike. The theater can allow the seat lookups and file edits, and set calls to its custom email tool to wait for approval.